**Q: I'm taking a cash forecast to my lender next week. How will I know what it's based on and what might be missing?**

The cash-flow-snapshot skill in Anthropic's small-business plugin tells Claude always to say what the forecast was built from, because owners take these forecasts to lenders and named inputs make them defensible. It must also list anything unavailable on that run. The skill's example reads:

```
Built from: QuickBooks (AR, AP, fixed costs), Shopify (payout timing), Ramp
(uncoded card spend).
Not available this run: Stripe — auth expired. Any Stripe revenue is missing
from these inflows.
```

Here AR and AP are accounts receivable and payable. The skill holds that the second half matters more than the first: "An owner who knows what's missing can judge the number. One who doesn't will trust it completely."